**Comparison: ledgers and storefronts as locale sources in smb-onboard**

To learn a business's country, currency and financial year end, the smb-onboard skill in Anthropic's Small Business plugin points Claude to two kinds of connector. Accounting ledgers come first. A storefront or point-of-sale connector is used only when no ledger is connected.

| Connector | Kind | What to read | Notes |
|---|---|---|---|
| QuickBooks | Ledger | `company_info` | |
| Xero | Ledger | `get_organisation_info` and `get_organisation_financial_year` | Two tools |
| MYOB | Ledger | `myob_get_financial_year_dates` | |
| NetSuite | Ledger | `ns_getSubsidiaries` | Country and currency; ask for the year end if the connector does not expose it |
| Zoho Books | Ledger | `get_organization` | `country_code`, `currency_code`, `fiscal_year_start_month` |
| Shopify | Storefront or point of sale | `get-shop-info` | Country and currency |
| Square | Storefront or point of sale | Merchant record via `make_api_request` | `country`, `currency` |

The main difference between the groups lies in the financial year end. Neither the Shopify record nor the Square record holds one. Claude is therefore told to ask for that field alone during the interview, with the words "When does your financial year end?", and not to ask again about country or currency. Shopify and Square are treated as peers, so Claude reads whichever is connected.

Among the ledgers, two need extra handling. NetSuite may leave the year end unexposed, in which case the owner supplies it. Zoho Books reports when the year starts rather than when it ends: `fiscal_year_start_month` is a month index counted from zero, and the year end falls on the last day of the preceding month.